**We have several locations. Am I right that Markifact's Google Business Profile plugin for Claude breaks its reporting down by location rather than only handling reviews and posts?**

Yes, that matches how it is described. The Claude marketplace listing for Google Business Profile by Markifact says that Markifact's Google Business Profile MCP, the tool behind the plugin, "reports on calls, directions and views per location." Those are the three measures the listing names: calls, directions and views, each reported per location. Reporting sits alongside the other functions in the listing, which are replying to reviews, publishing posts and photos, and updating hours and business details, with every change waiting for your approval.